A civic-tech volunteer wants residents to ask questions across years of town council minutes, all loaded into one request. Her database reports text size in characters: 2.1 million for the last five years and 3.2 million for the full history.

Claude Fable 5.2, Claude Opus 5.6, Claude Sonnet 5.6 and Claude Haiku 5.5 each have a context window of 1M tokens. On the current tokenizer, that is roughly 2.5M Unicode characters or 555k words. By this estimate the five-year set fits and the full history does not.

She may remember a figure of about 750k words per 1M tokens. It applies to models that came before the tokenizer introduced with Claude Opus 4.7, and using it for these four models overestimates how much text fits. The 555k-word and 2.5M-character figures are approximations too, so a set close to the limit needs some margin.